The Claude Marketplace, found at claude.com/marketplace, is organized around three actions that teams can take with Claude. The first is to add plugins, which connect apps, data and tools to Claude. The second is to buy agents and products, meaning Claude-powered software from Anthropic's partners. The third is to scale with service partners, who are certified experts that help an organization implement and scale Claude.